**Fewer than 100 screenshots can fill a 200k context window**

Well under 100 screenshots can be enough to exhaust a 200k context window, given that the system prompt, tool definitions and text content take their share too. The reason is that a computer use agent produces an image with each action, and an image uses about 1,000–1,800 tokens, with resolution determining where in that range it falls. These estimates are Anthropic's, from "Best practices for computer and browser use with Claude" (May 13, 2026).